**Worked example: reconstructing an engineer's day from the Compliance API**

An administrator at a Claude Enterprise organization wants to know which parts of one engineer's work the Claude Compliance API can show. The engineer did four things.

**1. Tested prompts in Claude Console and ran a script against the Claude API with an API key.** The Compliance API holds neither the prompt text nor the model responses. The sole exception would be a flagged message returned by the Safety Cases API.

**2. Used Claude Code with a Claude Console Developer API key.** That usage is excluded. It would be excluded as well if the engineer had run Claude Code through any cloud platform.

**3. Ran a local Cowork session, meaning a session on the laptop, and pasted in a screenshot.** Assume that zero data retention is not in effect and the transcript is retrievable. The administrator sees the engineer's prompts, the assistant's responses, and tool activity. A placeholder `text` block marks the screenshot, because images and other binary content are omitted. No thinking blocks are present. The session's system prompt is replaced by a marker message, and `text` blocks carry no citation metadata.

**4. Had an MCP server configured for that session.** Tool activity is part of the transcript, but the tool definitions and the MCP server configuration are not. That omission applies equally to remote sessions, which run in the cloud.

Of the four items, only the Cowork session yields content, and that content is limited to prompts, responses, and tool activity.